Rescued files from a restore or redeploy of self-hosted Claude Managed Agents deserve the caution that you'd give any untrusted content, since an agent produced them. Three habits apply to each session's `/workspace` archive. Choose an empty directory as the place to unpack. Don't run `git` there, and remember that editors and shell prompts count. Before either of those, verify that the archive contains what you meant to save by viewing its file list with `tar -tf`.